"Migrate accounts" starts a 30-day window in a Claude for Teachers organization, using the organization's domains. Every existing Claude account on the domain is notified, including individual Claude for Teachers accounts. Each one chooses to bring what it can, start fresh, or do nothing, and not everything can move. An account that does nothing closes at the deadline and is deleted, along with its data, per Anthropic's data retention practices.